The alternative Haiku coding prompt was written to correct how one model behaves with the Claude API's beta advisor tool, which lets an executor model ask a stronger advisor model for a plan. Claude Haiku 4.5 applies the default advisor guidance conservatively. For research and lookup workloads, the low call rate that results is appropriate. For coding workloads it gives up quality, since an early consult there is reliably worth its cost. The prompt therefore targets Haiku executors whose work is predominantly coding or write tasks.